Jonas is threat-modeling a desktop MCP client that receives its sign-in result on a local port. The client identifies itself by a web address on his domain, and he assumes that no other program can pose as it.

Model Context Protocol proposal SEP-991 (created 2025-07-07, Final and kept as a historical record) warns otherwise. Client ID Metadata Documents, where `client_id` is an HTTPS URL to the client's JSON metadata, cannot prevent localhost URL impersonation by themselves. An attacker supplies the legitimate client's metadata URL as `client_id`, binds to the same localhost port the real client uses, and intercepts the authorization code when the user approves.

Detection is difficult: the server sees the correct metadata document, and the user sees the correct client name. Jonas should list this as an open risk for redirects such as `http://localhost:3000/callback` and consult the current MCP specification for authoritative requirements.